When an organization wants to see what each product spends on the Claude API, or to allocate costs and control access by department, it can divide its usage into workspaces on Claude Platform. One workspace per project or product keeps usage and cost tracking separate. One workspace per team supports different access arrangements, such as limited access for support staff working with customer tools, dedicated API keys for data scientists, and developer access for engineers.